**Claude for nonprofits, first technical steps for an admin? And do we need SCIM?**

The technical work sits in Foundation, the first of four rollout phases, which covers setup and access. Complete your user management and technical configuration there. That means SSO (single sign-on), plus SCIM for user provisioning if you are on an Enterprise plan. So the SCIM step applies to Enterprise plans, while SSO is part of the recommended configuration in general. During the same phase, set your data retention and sharing policies. Anthropic's getting started guides cover SSO, user management and technical configuration, and the Claude help center is the place to bookmark for technical support.